An update to a memory can be made conditional, so that it only goes through when the stored memory meets a stated condition. A failed condition makes the request fail with HTTP status 409, while an update with no condition set is applied unconditionally. The Anthropic Terraform provider exposes this choice on its `anthropic_beta_bedrock_memory` resource through the optional `precondition` attribute.